A marketer who needs a whole drip campaign with suggested A/B tests, or an end-to-end map of a sequence drawn as a flow diagram, has a matching tool in Anthropic's knowledge-work-plugins repository on GitHub. The same tool covers flows for onboarding, lead nurture, re-engagement, win-back and product launches. What it delivers goes beyond the written emails to include send timing, branches, exit conditions and benchmarks for performance. That tool is the skill named email-sequence, part of the Marketing plugin.